An automation developer, Kwame, is building a small ticket tool that calls Claude Code once per bug report. He wants to save some handle next to each ticket so that a later comment can go back to the same conversation, but he does not know where such a handle comes from.

It is in the JSON output of Claude Code's non-interactive mode. Running `claude -p` with `--output-format json` prints JSON that contains a `session_id` field. That value identifies the conversation, and `--resume` accepts it to continue exactly that conversation.

```bash
claude -p "Triage this crash in the export job" --output-format json | jq -r '.session_id'
```

Kwame saves the printed value with the ticket. When a comment arrives, his tool loads it into `saved_id` on the same machine and runs:

```bash
claude -p "The reporter says it only happens on Mondays" --resume "$saved_id"
```